**What does `allowedAdminConsoleOrgUUIDs` do, and where does it go?**

It belongs in Claude Code's managed settings, and it names an Admin Console organization. After sign-in, the settings of the organization that it names are applied. Claude Desktop v19.28495.1 (2026-12-15) added the key for third-party (3P) deployments.

Take care if you are creating the managed settings file for this purpose. A new settings file also needs this entry, which keeps Claude Desktop's policy in force:

```
"parentSettingsBehavior": "merge"
```